Claude for Government, Anthropic's platform for federal and state agencies, limits its usage exports to metering data only. Because of that limit, agencies can answer ATO (authority to operate) and IG (inspector general) requests without moving sensitive material. Conversation history on the platform stays local, on the agency-managed device.